Rather than uploading files by hand, a Claude Team plan member can have Claude search for context and retrieve it from documents, emails, calendars and team communications that already exist in the team's tools. The supported tools include Slack, Microsoft 365, GitHub, Google Calendar, Gmail and Google Drive. The feature that ties Claude to each of them is the plan's set of connectors.